**Q: With Threads in the Claude Messages API, I figured I could branch by pointing two follow-ups at the same earlier response. The second one got a 400. Why?**

Each response in a Thread can be continued only once. A request names the response that it continues in `previous_message_id`. If that response has already been continued, `POST /v1/messages` returns HTTP 400 with the code `thread_already_continued`.

Your first follow-up used up the single continuation, so the second was rejected. To carry on, continue from the `id` of the Thread's most recent response. In practice your client should replace its stored ID after every completed turn so that `previous_message_id` always names the newest response.